**Debugging diary: getting a fallback credit token to redeem**

*Goal:* when claude-sonnet-5-6 refuses a request on the Claude API, retry on a fallback model with the fallback credit token. The feature is in beta.

**First attempt.** The refusal had no token field at all. I had put `fallback-credit-2026-07-01` only on the retry. It has to be on the first request, the one that gets refused. After I added it there, the field appeared.

**Second attempt.** I appended the refusal's assistant content to continue the partial response and got a 400:

```text
fallback_credit_token: request body (including render-shaping fields such as tool_choice/thinking) does not match the original refused request
```

With an appended message, this can mean that the content doesn't match or isn't accepted. The prescribed move is to resend without the assistant message while keeping the token, so I did that.

**Third attempt.** The same error came back, which pointed to the other cause: a field, a message or a beta that differs from the refused request. Comparing the two bodies showed that our history helper removes thinking blocks before every send after the first. I turned that off for retries.

**Fourth attempt.** The bodies were now equal and the message hadn't changed. The `anthropic-beta` headers differed, because our main client adds a second beta that the retry client lacked. A beta on only one of the two requests can fail the match with the very same wording as a body difference. Both requests now send identical betas, and the token redeemed.

*Note for the team:* on this error, restore whatever differs. If the original value can't be restored, retry without the token.